Two versions of a spreadsheet assistant run side by side, one on Claude Sonnet 5 and one on Claude Sonnet 5.5. Both have a slider that lets users ask Claude to work harder, and the developer wants to predict what moving it does to prompt caching.

The slider changes the top-level effort of the Claude API request, and effort is part of the prompt. The effect depends on the model.

On Claude Opus 5, Claude Sonnet 5, Claude Fable 5, Claude Mythos 5 and earlier models, changing it between requests can miss the cache for tools, the system prompt and messages. On other models, including Claude Sonnet 5.5, the cache for tools and the system prompt is kept, and only the message cache can miss.

Her Claude Sonnet 5 version therefore risks losing more per change. For planning, she should still treat any top-level effort change as invalidating the whole cache.